**The `companyAnnouncements` setting in Claude Code**

`companyAnnouncements` is a Claude Code setting that displays announcements on startup. It was added in version 2.0.32, released on November 4, 2025. That release listed one other change, the un-deprecation of output styles based on community feedback. The command `claude --version` reports the installed version, which shows whether an installation is 2.0.32 or newer.